An agent loop on the Claude Messages API may be tempted to tidy up history between tool calls, for instance by rewording an old message or adjusting `system` or `tools`. Such edits are risky. Whatever a sent request contained in those fields should be left alone until the conversation ends, and the blocks of type `thinking` and `tool_use` have to be resent during tool use in their original form. Altered history can trigger a 400 error when `thinking` blocks are sent back to a model with preserved thinking.